Wei is adding a button to a volunteer-scheduling website so that coordinators can link their Zoom accounts for chat. He is unsure which work belongs to the browser, which to the server, and which Zoom addresses to call.

The in-app web flow recommended for browser demos by the Zoom plugin's Team Chat OAuth setup example (anthropics/knowledge-work-plugins repository) divides the work in this order:

1. The user clicks **Connect Zoom User** in the interface.
2. The backend returns the authorize URL, `https://zoom.us/oauth/authorize`, with a generated `state` value.
3. The browser is redirected to the Zoom consent screen.
4. The callback route validates `state` and exchanges the `code` it received at `https://zoom.us/oauth/token`.

Two different Zoom URLs are involved: one for authorization and one for the token exchange. The `state` value appears twice, generated by the backend at the start and validated by the callback route on return.